**Q: How often will Claude Desktop hit our bootstrap server? Trying to size it.**

Besides the fetch at launch, two timers matter. The app keeps the bootstrap response (the per-user configuration JSON from your endpoint) in memory until the `expiresAt` you return, or for 1 hour by default.

It also re-checks in the background on the interval set by `configRecheckIntervalMinutes`. The default is 10 minutes, and values from 2 to 30 are allowed. Those re-checks are conditional requests, so when a user's configuration hasn't changed, the cost to your server is a `304` response.